**Q: We already wrote a logic model for a funder. Should I give it to Claude when asking for a theory-of-change diagram, or start from scratch?**

Either approach works, and they give you different things. Pasting a formal logic model, or a paragraph from a grant narrative, into the chat lets Claude build the causal chain from your own framing instead of a generic one. That material is optional, since a sentence or two about the program is sufficient. The case for leaving it out is that a vague starting description often surfaces assumptions you didn't realize you were making. Paste the document if you want the diagram to match how your organization frames the work, and start loose if hidden assumptions are what you're hunting for.